**Q:** Weird one. `client.messages().create(params)` returned fine, and then several lines later, when I read a field off the `Message`, I got `AnthropicInvalidDataException`. Why didn't the call itself fail? I'm on the Anthropic Java SDK.

**A:** You're seeing the default behavior. If the Claude API sends back a response whose shape doesn't match the type the SDK expects, the Java SDK doesn't raise anything at the time of the call. `AnthropicInvalidDataException` is thrown only when your code directly accesses the property that has the wrong type. That's why the stack trace points at the line that reads the field. It also means that a mismatch in a property you never read produces no exception by default. If you'd rather fail early, call `validate()` on the response.